`CompactBeforeNextTurn()` in C# and Go tells the Claude SDK's beta tool runner to compact the conversation ahead of its next turn. The same on-demand helper is spelled `compact_before_next_turn()` in Python, `compact_before_next_turn` in Ruby, and `compactBeforeNextTurn()` in TypeScript, Java and PHP. It requires a beta header. It is also unavailable while the runner's `context_management` parameter contains a `compact_20260112` entry, the setting for compaction at a token threshold.